Narrowing a Claude Enterprise chat list to certain projects, or paging through it backward, is not possible while the Compliance API query is organization-wide. Both abilities become available once the List chats request names specific users through `user_ids[]`. In that user-filtered form, project filtering uses `project_ids[]` and backward pagination uses `before_id`.